# Review notes on a Claude Code champion's draft channel replies

Sam is a new Claude Code champion, the teammate who helps colleagues adopt the tool. A more experienced champion reviewed four of Sam's draft replies.

**Draft 1:** "Claude Code speeds up everything, so you're not really faster by hand."

This overclaims. For code that someone writes routinely, they probably are faster without it. Suggest the jobs they put off, like test scaffolding, legacy files or a service they don't know, since the leverage is greatest there. Offer to time one tedious task both ways.

**Draft 2:** "Set aside a week to learn the platform."

Claude Code isn't a platform to learn. It is either the "Code" tab in the Claude app or a terminal command with a roughly two-minute install. Propose one real bug, and say plainly that dropping it is reasonable if the first session returns no value.

**Draft 3:** "I have a pre-commit workflow. Book time and I'll explain it."

Post the file instead. A custom skill lives at `.claude/skills/<name>/SKILL.md`, so your `/ship` skill, which runs tests and lint before committing, is here:

```
.claude/skills/ship/SKILL.md
```

Skills are plain Markdown, which lets colleagues adopt one straight away. A one-line description is all the post needs.

**Draft 4:** "Since you want to get good at this, I'll write you a training plan."

Your role is the warm introduction, and the onboarding program is not yours to run. Once a colleague moves from "should I try this" to "how do I become effective with it," link the official Quickstart and Common workflows pages. They explain useful features that are difficult to discover alone.